Rania runs marketing for a small furniture retailer and has just inherited the company's paid ads. She needs help with many parts of the job at once: forecasting a budget, checking campaigns, testing ad creative and working out which channel earned a sale. She would prefer one addition to Claude over a pile of separate tools.

The Claude marketplace lists a plugin that covers this range: PPC & Paid Media Skills - Automations.app, made by Automations.app. It bundles 12 agent skills for PPC and paid media. According to its listing, they span paid search, paid social, media buying, budget forecasting, campaign QA, creative testing, conversion measurement, attribution and cross-channel optimization. Rania can get it through the "Add to Claude" link on the plugin's marketplace page.